"What do these models get called on Google's side?" asks a developer moving a chess-commentary service from the Claude API to Claude Models on Google Cloud (Anthropic managed). He expects to rename every entry in the service's settings.

No renaming is needed, because this offering uses the same model IDs as the Claude API. The list includes:

| Model | Model ID |
| :--- | :--- |
| Claude Fable 5.2 | `claude-fable-5-2` |
| Claude Opus 5.6 | `claude-opus-5-6` |
| Claude Sonnet 5.6 | `claude-sonnet-5-6` |
| Claude Haiku 5.5 | `claude-haiku-5-5` |

Earlier versions are offered as well, among them `claude-fable-5-1`, `claude-fable-5`, `claude-opus-5-5`, `claude-opus-5`, `claude-opus-4-8`, `claude-opus-4-7`, `claude-opus-4-6`, `claude-sonnet-5-5`, `claude-sonnet-5` and `claude-sonnet-4-6`. If the commentary service sends `claude-sonnet-5-5` today, it keeps sending that exact string. His remaining task is to confirm that each ID in the settings appears among the models offered.